Installing artifacts as apps is a Claude beta feature that admins of Team and Enterprise organizations can control in two places. One is organization settings, and the other is device policy (MDM). The two do not have to match. Wherever they differ, the stricter of the two is the one that applies.